Reviewing the literature map Claude drew from her attached papers on AI in schools, an education researcher finds one placement she disputes. Her instinct is to copy the whole thing onto a whiteboard and move the paper by hand.

There is no need. When told where a boundary should fall differently, Claude redraws the map, and the correction reshapes it. The map groups papers into clusters by claim and joins camps with tension lines where they disagree, so she can also ask how those lines change. In the same conversation she writes:

```
I think the Williamson paper belongs between the analytics and
critical camps, not inside analytics. Redraw with it as a bridge
and show me what changes about the tension lines.
```

Since the clusters are Claude's interpretation, a disagreement like hers may be where her own argument starts taking shape.